Lessons on a tutoring marketplace last at least 30 minutes. The TypeScript backend asks Claude to read booking messages, and its JSON schema puts `minimum: 30` on the lesson length. The developer removed his own range check, assuming the SDK would reject shorter lessons.

That assumption fails with his helper. He uses structured outputs through `jsonSchemaOutputFormat()`, the Claude TypeScript SDK helper that passes a plain JSON schema to `client.messages.parse()`. `minimum` is a constraint that the API doesn't support, and this helper performs no validation of the response, so a violation goes uncaught. Here it differs from `zodOutputFormat()`, the Zod-based helper, which validates the response.

He can define the shape in Zod and move to `zodOutputFormat()`. Alternatively, he can keep the plain schema and restore the check, comparing the lesson length in `response.parsed_output` with 30 before saving the booking.